**Our bill came in well above my estimate after we started sending whole codebases to Claude Haiku 5.5. I budgeted $0.10 in and $0.50 out. What went wrong?**

Those figures are the starting prices per million tokens, and they cover only prompts of up to 100,000 tokens. Claude Haiku 5.5 has a second tier for prompts over 100,000 tokens, and a whole codebase can land in it.

In that longer tier, each rate is five times higher. Input becomes $0.50 and output becomes $2.50 per million tokens. Prompt caching follows the same multiplier: both cache write prices (5-minute and 1-hour) and the cache read price are five times their short-prompt values. Check how many of your prompts exceed 100,000 tokens, and budget those at the higher rates.